`content_block_start` is a streaming event type in the Claude API. It marks the beginning of a new content block, which is one unit of the response, such as thinking or text. In the Python SDK, `event.content_block.type` names the kind of block, so code can print a header before the content.

```python
with client.messages.stream(
    model="claude-opus-5-6",
    max_tokens=64000,
    messages=[{"role": "user", "content": "Analyze this problem"}]
) as stream:
    for event in stream:
        if event.type == "content_block_start":
            if event.content_block.type == "thinking":
                print("\n[Thinking...]")
            elif event.content_block.type == "text":
                print("\n[Response:]")
```